A Linked billing connection ties a customer's Claude organization to a developer's OAuth app. It results from a single approval, so individual requests don't need approvals of their own. It lasts until either the customer or the developer ends it. Once the product's back end has exchanged the one-time code from the approval for the connection's ID and OAuth tokens, Anthropic can bill the customer's organization for requests that the back end makes for that customer. Linked billing is a feature of Claude Platform OAuth, which is in beta.